Sofia's CI agent saves its conversations to a shared database. The first job checks the repository out into one folder, and the follow-up job, on another runner, uses a different folder. She wants the follow-up job to carry on the first job's conversation.

She must align those folders. The Claude Agent SDK addresses each transcript in a `SessionStore` (the adapter that mirrors transcripts to your backend) with a `SessionKey`, and the key's `projectKey` field, `project_key` in Python, is an encoding of the working directory. Resuming or continuing a session from the store therefore has to happen from a working directory that matches the original run's. Sofia sets both jobs to run from the same path.

One exception exists in the TypeScript Agent SDK v0.3.234 or later: setting `CLAUDE_CODE_PROJECT_DIR_NAME` beside `CLAUDE_CONFIG_DIR` in a query's `env` option keys sessions by that name instead.